A `redacted_thinking` block carries encrypted data and has no text field, yet token-estimate events can arrive within it in a Claude API stream. This happens when the request sends the `thinking-token-count-2026-05-13` beta header, which adds `estimated_tokens` to `thinking_delta` events:

```json
{"type":"thinking_delta","thinking":"","estimated_tokens":150}
```

A client that builds content blocks from raw events has to accept such a delta for a redacted block, where there is no field to receive thinking text.